The company-wide data skill is a Claude Cowork skill that Anthropic's finance and strategy team shipped and that anyone at Anthropic can install. It knows the data warehouse's schema, its naming conventions and the quirks of its tables. With it, a product manager or a sales manager can ask the warehouse a question without knowing SQL or which of seventeen tables has the needed number. Anthropic's guide "How teams at Anthropic use Claude Cowork" calls shipping this skill the team's "true unlock."